**The `TOOLS` list**

`TOOLS` is the Python list that holds the tool definitions in Anthropic's customer support agent guide. Each entry is a dictionary with a `name`, a `description` and an `input_schema`, and the example has one entry, for `get_quote`. The list lives in `config.py` next to the model name, and the Anthropic Python SDK receives it through the `tools` argument of `messages.create`, written as `tools=TOOLS`. The outline below abbreviates the last two values.

```python
MODEL = "claude-opus-5-6"

TOOLS = [
    {
        "name": "get_quote",
        "description": ...,
        "input_schema": {...},
    }
]
```